**There's a huge binary sitting in one of our test folders. Will it dominate the sizes in the Code Modernization pane?**

A cap prevents that. The Code Modernization plugin's early-access live progress pane counts a single file for at most 400 KB, so that a binary in a test folder does not end up as a system's bulk.

The unit of size depends on where the pane got its information. Where the plugin's map of the code supplied sizes, the pane uses lines. Where the units were instead read off the file tree, it uses bytes of source.